Daniel, who runs investor relations tooling, needs every statement in a quarterly letter traced to a document before legal approves it. He wants the statements checked independently and the checks themselves challenged.

The match is the fan-out plus adversarial verification pattern, run as a Claude Code dynamic workflow: a script Claude writes to spawn and sequence subagents, launchable from the Python Agent SDK. The Claude Cookbook fact-check example arranges it in four stages:

1. **Extract:** a single agent reads the draft and pulls out the factual claims.
2. **Verify:** each claim gets its own agent, running in parallel and reading the sources fresh in a clean context.
3. **Skeptic:** an adversarial agent challenges verdicts before acceptance (in the example prompt, one skeptic per "confirmed" verdict).
4. **Report:** a final agent compiles a go/no-go report, returned as the workflow result.

Daniel describes these stages in his prompt.